rill-connector, rill-rillyaml and rill-theme are three of the eight skills in the Rill plugin, a Claude marketplace plugin for projects on the Rill business intelligence platform. The rill-connector skill covers connector configuration. The rill-rillyaml skill covers settings that apply at the project level. The rill-theme skill covers theming.